**Q: Claude Code refused to send a message to one of my other sessions. What triggers that?**

Claude Code declines to send a cross-session message for three kinds of reasons: it's too large, it's too frequent, or it's addressed to a target Claude Code won't deliver to. Examples include:

- The message exceeds the size cap.
- A rapid burst to a session on this machine has hit what that session's inbox accepts.
- A session beyond this machine is listed as unable to receive cross-session messages.
- A reply target on this machine fails a safety check, such as being symlinked.

These refusals happen at sending. Separately, the receiving session applies its own inbound controls, which can hold or drop a message that was sent.